**What to enter so Claude Desktop on 3P users can sign in with Google**

When users have Google Workspace or Cloud Identity accounts, they can sign in inside Claude Desktop on 3P to reach Google Cloud's Agent Platform, formerly Vertex AI. The app needs the organization's own OAuth client: an ID shaped like `1234567890-abc123.apps.googleusercontent.com` and a secret shaped like `GOCSPX-xxxxxxxxxxxxxxxxxxxx`. It also needs the GCP project ID and region. An empty scopes field gives the default scopes, the Vertex AI base URL may stay blank, and no credentials file path field appears. This layout belongs to the **Credential kind** value **Interactive sign-in**.